**I put `disable_parallel_tool_use` next to `max_tokens`. A reviewer says it's in the wrong spot**

Also, our Java team can't find that name. Who's right?

**Answer:** The reviewer is. In a Claude API request, `disable_parallel_tool_use` is not a top-level parameter like `model` or `max_tokens`. It is a field of the `tool_choice` object and sits beside the `type`:

```json
{"type": "auto", "disable_parallel_tool_use": true}
```

Your Java colleagues need a different spelling. The Java and PHP SDKs name the setting `disableParallelToolUse`, while the C# and Go SDKs capitalize the first letter: `DisableParallelToolUse`. Its effect follows the `tool_choice` type: at most one call with `auto`, exactly one with `any` or `tool`. Those last two types return a 400 error on models without forced tool use.